**Q: I've always assumed Claude has to see every tool schema at the start or it can't use the tool. Still true?**

No. Tool search on the Claude API keeps tool definitions out of the context window until Claude asks for them. Suppose you have 50 tool schemas. Instead of loading all of them into context upfront, you do two things:

1. Mark those tools with `defer_loading: true`.
2. Add a tool search tool.

Claude then discovers the deferred tools on demand. The tradeoff is a small amount of latency, because looking up a tool takes one extra turn. In return you get a large reduction in baseline context usage, the tokens occupied by definitions before any work begins.